**The workspace-scoped base URL of Claude Models on Google Cloud (Anthropic managed)**

Claude Models on Google Cloud (Anthropic managed) is the Claude API, run by Anthropic and reached through a Google Cloud project. It serves Claude API endpoints under a base URL that names the project, a location and the workspace:

```text
https://claude.googleapis.com/v1/projects/{project}/locations/global/workspaces/{workspace}/invoke
```

Replace `{project}` with your Google Cloud project ID and `{workspace}` with your workspace ID, which starts with `wrkspc_`. The ordinary Claude API path goes after `invoke`, which places the Messages API at `.../invoke/v1/messages`.